**Independent lookups versus step-by-step reasoning**

Ask one question about a tool-heavy Claude API workflow: must Claude think about each tool result before choosing the next call? If the answer is yes, handing the calls to a script brings little benefit. If the lookups are independent of one another, such as retrieving hours for 40 different engineers, a script can make all the calls and print only a short result for Claude to read. That second pattern is the one served by programmatic tool calling, in which Claude writes the script and the code execution tool runs it. The feature is unavailable on Claude Haiku 4.5.